Charts, inputs, maps, data sources, the CLI and custom components are the parts of Evidence.dev addressed by one set of Agent Skills written for AI coding agents. Those skills are unofficial and come from Devkind. In the Claude marketplace, the plugin that bundles this coverage of the six topics is called Evidence Skills by Devkind.